# What happens between extraction and "ready"

A first start of self-hosted Claude Managed Agents on Docker Compose, the development setup for one machine, passes through four stages. Each has its own signal.

**Extraction.** The release archive is unpacked, and work continues in its `compose` directory:

```bash
tar -xzf <archive>.tar.gz && cd <archive>/compose
```

The shell's umask matters at this moment, although the effect appears later. With a umask stricter than `022`, the extracted binaries lack execute permission for other users, and the server container cannot launch them. Setting the umask to `022` and extracting again repairs this.

**Build.** Once `.env` exists, one command builds the stack and starts it:

```bash
docker compose up --build -d
```

On the first run, the build pulls from three places: Docker Hub, the Alpine package repositories and GitHub releases. The machine needs network access to all three.

**Listening.** The server runs as the Compose service `cma-server`, so its log is followed by that name:

```bash
docker compose logs -f cma-server
```

The line to wait for contains `msg="cma-server listening"`. After it appears, press Ctrl+C to stop following the log.

**Readiness.** The last check is a request to the readiness endpoint:

```bash
curl -s http://127.0.0.1:8400/cma-server/readyz
```

| Answer | Meaning |
|---|---|
| `"status":"ready"` | The server is ready. |
| `"status":"degraded"` for a few seconds after start | Normal, because the first checks are still running. |
| `"status":"degraded"` that persists | Troubleshoot. |
| `"status":"not_ready"` | Troubleshoot. |